`audioParams` is the example Zoom RTMS audio configuration in the partner-built Zoom plugin for Claude. Its numeric values mean MEDIA_CONTENT_TYPE_RTP content, a 16kHz sample rate, a mono channel, the L16 (PCM) codec, a mixed stream of all participants, and delivery at 20ms intervals.

```javascript
const audioParams = {
  content_type: 1,  // MEDIA_CONTENT_TYPE_RTP
  sample_rate: 1,   // 16kHz
  channel: 1,       // Mono
  codec: 1,         // L16 (PCM)
  data_opt: 1,      // Mixed stream (all participants)
  send_rate: 20     // 20ms intervals
};
```